Read about the limitations first and save second. That order applies whenever you plan to use your own key in a workspace on the beta Enterprise Frontier Safeguards with Claude Models on Google Cloud (Anthropic managed), and it holds equally if you pick the key while creating the workspace. The reason is that there's no reversing the attachment of a customer-managed key, which you choose in the Claude Console setting named **Encryption key**.